**Someone on our team called the "tunnel connector" in a Claude Platform MCP tunnel an agent. We use Managed Agents too, so do I manage it over there?**

No. The tunnel connector, also called the outbound connector, is cloudflared, Cloudflare's open-source connector, and it is not related to a Managed Agent. It is one of the two containers that you run in your own network, next to the proxy that routes requests to your MCP servers.

Its work is transport. cloudflared initiates the outbound-only connections from your network to the tunnel edge, which consists of Cloudflare edge servers, and it carries encrypted traffic between that edge and the proxy. MCP tunnels on Claude Platform are in research preview.